**How to move to a newer Claude model after a deprecation announcement**

These steps are for someone whose preferred Claude model has just been announced as deprecated and has not yet been retired.

1. **Start right away.** Anthropic's suggestion is to experiment with newer models as soon as possible after the announcement. The goal is to settle on the best alternative before the retirement happens.

2. **Gather your own test material.** Pick the kinds of prompts and conversations that matter most to you. A person who uses Claude mainly to edit essays would collect editing requests, and a person who uses it to plan projects would collect planning discussions.

3. **Compare side by side.** Give that material to different models and read the responses next to one another to see which model suits you best.

4. **Turn on memory and past-chat search.** Enabling memory and allowing Claude to search your past chats can help a new model learn your preferences and communication style and adapt to them immediately.

5. **Look for what has improved.** A comparison that checks only for resemblance to the old model misses part of the picture. Anthropic encourages exploring the changes too. Newer models often perform better on complex topics, brainstorm and collaborate better, and follow instructions more closely. You may find these improvements valuable even when they come with a change from what you are used to.

Include a few prompts in step 2 that exercise those areas, such as a hard question or a request with several detailed instructions, so the comparison in step 3 can show them.